A pooled group budget in Claude Enterprise gives a group one shared monthly amount that its members draw from. It works alongside each member's own spend limit and does not replace it. Usage counts against both, so a member stops when their own limit runs out or when every pooled budget they can use runs out. It differs from a group spend limit, which applies the same amount to each member separately. The control is for organizations on usage-based billing.